**Which values does `anthropic_beta_environment` report back that I can't set myself? I also want to tell whether an environment has been archived.**

The `anthropic_beta_environment` resource of the Anthropic Terraform provider has four read-only attributes, all strings. `id` is the environment identifier, of the form 'env_...'. The other three are RFC 3339 timestamps: `created_at` records when the environment was created, `updated_at` when it was last updated, and `archived_at` when it was archived.

To check the archive status, look at `archived_at`. It is null if the environment is not archived, and it holds the timestamp of archiving otherwise.